A hydrologist has a year of sensor readings sitting as files in a cloud bucket and wants them in a table he can query.

He needs a BigQuery `load` job, which ingests data from GCS (storage addressed by `gs://` URIs) into a table. The bigquery-api skill in claude-tag-plugins states that a job sets exactly one of `configuration.query`, `.load`, `.extract` or `.copy`, so loading and querying are separate jobs.

```json
{"configuration": {"load": {
  "sourceUris": ["gs://..."],
  "destinationTable": {"projectId": "p", "datasetId": "d", "tableId": "t"},
  "sourceFormat": "CSV",
  "writeDisposition": "WRITE_APPEND"
}}}
```

`sourceFormat` is `CSV`, `NEWLINE_DELIMITED_JSON`, `PARQUET`, `AVRO` or `ORC`. The other key fields are `schema`, `autodetect`, `skipLeadingRows` and `fieldDelimiter`. He submits the job with `jobs.insert`, at `POST /projects/{p}/jobs`.